A finance director notices that her company's Claude usage is climbing. Staff like a particular model and choose its most thorough setting even for two-line emails. She doesn't want to take the model away, only to rein it in.

On the Claude Enterprise plan, an effort limit does this. It is part of model access settings in Organization settings > Models, and it determines how much computation members can apply per response on a model. Higher effort levels produce more thorough responses but consume more usage, so a lower cap trades some thoroughness for less consumption. The limit can cover the whole organization or a specific custom role.

Her administrator should review each model separately. The available effort levels differ by model, and some models don't support effort level settings at all.